A developer at a furniture retailer is moving a product-description generator from the first-party Claude API (`api.anthropic.com`) to Google Cloud. Her migration checklist has two blank lines: who processes the prompts after the move, and whether the rules for keeping data change.

The answers depend on which Google Cloud offering she picks. On Claude Models on Google Cloud (Anthropic managed), Anthropic is the data processor, and the data retention policy is the same as for the first-party Claude API. If she chooses that offering, she can write "Anthropic" on the first line and "unchanged policy" on the second.

She should confirm the offering's full name before filling anything in. Claude Models on Google Cloud (Google managed) is a different offering, where the cloud provider is the data processor and its own retention policies apply.